A conversation designer has been asked to combine several agent prompts into one. Pasting them end to end seems wrong to her, and she wants a way to sort their contents first.

The single loop plan in the support-desk example of Anthropic's single-agent-loop-kit repository does this in a part titled "Prompt notes". Folding means moving a subagent's work into the main agent, and the notes collect what the fold step will need from each prompt under four headings: hard limits that belong in tools, persona to drop, instructions about other agents, and router rules that conflict.

In the "as-tool" example run, audited 2026-10-09, the entries cite files and lines. The eligibility rule at `returns.md:15` is a hard limit, the "Remy" character at `returns.md:1-2` is persona, `orders.md:4-5` is an instruction about another agent, and `router.md:17` conflicts with `router.md:18`.